The `claude --cloud` bundle upload, which sends a local repository to a Claude Code cloud session, rejects several checkout layouts on macOS, Linux, and WSL. It doesn't support starting inside a submodule, in a clone made with `git clone --separate-git-dir`, `--shared`, or `--reference`, in a checkout with `core.worktree` set, or in a repository that keeps its refs in the reftable format. Start from the main checkout of a plain `git clone` instead. A linked worktree with `git sparse-checkout` settings in its `config.worktree` file isn't uploaded either, nor is one Claude Code created with `worktree.sparsePaths`; use the repository's main checkout.